**Q: I have a question for Claude whose answer would probably be useful to the whole team. We use Claude Tag and have lots of channels. Which one do I post in?**

Post it in the public channel where that work happens. In Claude Tag, the test is who could use the result, and if the answer is anyone on the team, the request goes in public.

Pick the channel by the work it hosts, as you would when asking a human teammate. The people there can read Claude's answer without asking again, and they can add context or correct a detail in the thread. Direct messages are for work that is only yours, and private channels are for work that is only a specific group's.